Two requests come from Olu, a sales representative: an alert when his manager sends something pressing, and an alert for every single email from his largest customer.

The listener-creator skill in Anthropic's email-agent demo describes a pattern for each. A listener is a TypeScript file that reacts to email events.

The **AI-Powered** pattern is the preferred one: a basic filter on sender or type, a call to an AI agent for classification, action on the AI result, then a notification if the email is important. It suits the manager alert, where the content decides.

The **Simple Notification** pattern is a sender-only filter, a notification, and an optional star or label. The skill says to use it sparingly and only when the trigger is purely identity-based, giving the example "notify me about ALL emails from X". Olu's customer alert fits that condition.